If Claude opens a file or visits a site that was never part of the request, or the job grows beyond what was asked, the right response in Claude Cowork is to stop the task. Even a vague feeling that something is off should be taken seriously rather than dismissed. Checking each individual command isn't necessary. The Cowork user's job during a running task is to watch for unexpected patterns like these.